**Which Node version does the MCP Inspector need, and how do I install it?**

*I'm on Node.js 24 and assumed any 24.x release would do. Should I install the package globally first?*

Check the exact release, because not every 24.x qualifies. The MCP Inspector requires Node.js 22.23.4+, 24.22.1+ or 26.12.1+, so on the 24 line you need 24.22.1 or later. You can skip the install step altogether. The Inspector, which is the reference tool for testing and debugging Model Context Protocol servers, runs directly through `npx`:

```bash
npx @modelcontextprotocol/inspector
```